**"Not found" may only mean a wrong address**

Gabriel maintains the back end for a chain of gyms and wants an agent to run nightly. He guesses the API address from the title of a documentation page, gets a 404, and starts to think the capability isn't offered.

The launch-your-agent Claude Code skill advises against that conclusion. On a 404 for a Claude Managed Agents API path, its troubleshooting list says to check the live docs for the exact resource path before assuming that the feature doesn't exist.

Its example matches Gabriel's mistake. The docs page is named `scheduled-deployments`, while deployments, the objects that run an agent on a schedule, live at a different path:

```
/v1/deployments
```

A page's name and a resource's path can differ, so Gabriel should copy the path from the docs at platform.claude.com/docs/en/managed-agents/ and retry.